**Can cloud Cowork sessions and chats be monitored with OpenTelemetry?**

*Q: I was under the impression that Cowork telemetry only comes from people's laptops. Are cloud sessions invisible to our collector?*

Not necessarily. Cowork sessions that run in the cloud, and chats in the unified Claude experience, can also send events to your organization's collector if it meets the collector requirements for cloud sessions. Those events come from Anthropic's servers, so the collector must be reachable from the public internet. Among other requirements, the **OTLP endpoint** URL must start with `https://` and use a hostname rather than an IP address.

Under some compliance configurations, such as the HIPAA configuration, neither cloud sessions nor chats send events. Some chats, including Incognito chats, send none either.